# Decision guide: `files` or `generated_files` in the Compliance API

A message returned by the Compliance API's Get chat messages endpoint (`GET /v1/compliance/apps/chats/{claude_chat_id}/messages`) keeps uploads and assistant-made files in separate lists. Choose the list by asking who produced the file.

| You need | Read | Download with |
|---|---|---|
| An attachment the user uploaded | `files` | `GET /v1/compliance/apps/chats/files/{claude_file_id}/content` |
| A downloadable file the assistant created through tool use, such as a PDF, spreadsheet or slide deck | `generated_files` | `GET /v1/compliance/apps/chats/generated-files/{claude_gen_file_id}/content` |

Either list can be null on a given message.

**If the assistant made the file,** its entry has five fields:

- `id` looks like `claude_gen_file_abc123`. Handle the whole value as an opaque string, because its encoding may change without notice.
- `filename` is the display name.
- `md5` is a lowercase hex hash, and it is null when no stored hash is available.
- `mime_type` is filled in when the type is known.
- `size_bytes` is the size in bytes when it is available.

**If you rely on `size_bytes`,** remember that null has a different cause in each list. On an upload, the number measures the file's preferred downloadable variant, if known, and a null marks an older file uploaded before size was recorded. On a generated file, a null means that the file has expired or that its size is not recorded. A report that totals bytes across a chat should therefore count null sizes separately as unknown and should not add them as zero.